Step 5 of Task 4 (Chart Generation) in the initiating-coverage skill, from the equity-research plugin in Anthropic's financial-services repository, tells Claude to create a chart index. The index is a text file that documents all the charts produced. It comes after the steps that build the mandatory, remaining required and optional charts, and the skill's sample function for it is named `create_chart_index()`.